# Decision guide: which memory file holds a workplace fact

The memory-management skill in Anthropic's productivity plugin (anthropics/knowledge-work-plugins on GitHub) stores workplace knowledge in a short `CLAUDE.md` file and a larger `memory/` directory. Its templates show where each kind of fact belongs. The examples are the skill's invented ones.

**A fact about the user.** Name, role, team and a one-sentence description of the user's work go under Me in `CLAUDE.md`. A habit such as "Async-first, Slack over email" goes under Preferences. The file's other three sections, People, Terms and Projects, are tables that each end by pointing to fuller files such as `memory/glossary.md`, `memory/people/` or `memory/projects/`.

**A piece of shorthand.** `memory/glossary.md` offers four tables. "OKR" fits Acronyms, which records term, meaning and context. "Escalate" fits Internal Terms, "T" for Todd Martinez fits Nicknames → Full Names, and "Horizon" fits Project Codenames.

**Detail about a colleague.** A profile at `memory/people/{name}.md` takes "also known as" names, role, team and reporting line. A preference for Slack direct messages goes under Communication, responsibilities go under Context, and a liking for baseball goes under Notes.

**Detail about a project.** A file at `memory/projects/{name}.md` takes the codename, other names and status, and then What It Is, Key People and Context.

**A company-wide fact.** `memory/context/company.md` has tables for Tools & Systems, including internal names, for Teams and for Processes.

The people, projects and context folders exist for rich detail, such as full profiles and history, that is needed when a task is executed.